**Q: Is there a TypeScript package from Anthropic for Foundry, and where would I find its code?**

There is. Anthropic maintains a Foundry SDK for TypeScript, and its code sits inside the same GitHub repository as the main TypeScript SDK, `anthropics/anthropic-sdk-typescript`. Open the `packages/foundry-sdk` directory in that repository and you will find it there, along with its own changelog. The Foundry SDK was added in version 0.2.0, which was released on 2025-11-18, and that release is the earliest entry in the package's version history. Later releases went from 0.3.0 in June 2026 through 1.0.0 in October 2026 and on to 1.2.0 in December 2026.